A bootcamp instructor notices that her students read the little hints shown while Claude Code is working. She would like those hints to carry her own course reminders.

Those hints are spinner tips, and Claude Code 2.1.45 added the `spinnerTipsOverride` setting to customize them. Its `tips` entry takes an array of custom tip strings. Optionally, setting `excludeDefault: true` shows only the custom tips instead of the built-in ones.

```json
{
  "spinnerTipsOverride": {
    "tips": ["Run the tests before you push", "Commit after each exercise"],
    "excludeDefault": true
  }
}
```

With this setting her students see only her two reminders. The `excludeDefault` entry is the part that shuts out the built-in tips; she can leave it off because it is optional.